An editor plugin that Aiko maintains watches a project through a Model Context Protocol (MCP) server. Change messages arrive, yet some are silently dropped. Her handler compares each incoming address with the addresses she subscribed to and discards anything that isn't an exact match.

The exact-match test is the bug. In MCP 2026-07-28, `notifications/resources/updated` carries params of type `ResourceUpdatedNotificationParams`, which has two fields. `uri` is a required string that holds the URI of the updated resource. `_meta` is optional and has the type `NotificationMetaObject`. The `uri` might be a sub-resource of the one the client actually subscribed to, so it can differ from every entry that Aiko sent in the `resourceSubscriptions` field of her `subscriptions/listen` request. She changes the handler to accept such URIs and to reread the resource named in them. Params with only the required field look like this:

```json
{
  "uri": "file:///project/src/main.rs"
}
```